A karaoke bar's app lets guests attach a shout-out to each song request, and a Python job reviews them after closing. Its developer searches the night's list for text matching whatever Claude flagged, and that search breaks when two guests write the same words.

No text matching is needed in Anthropic's batch content moderation pattern for the Claude API. Many messages go into one prompt to `claude-haiku-4-5-20251001`, each numbered by `enumerate(messages)`:

```python
messages_str = "\n".join(
    [f"<message id={idx}>{msg}</message>" for idx, msg in enumerate(messages)]
)
```

Every entry in the returned `"violations"` array carries an `id`, and that `id` is the message's position in the submitted batch. It therefore works as an index into the original list. With `response_obj` holding the parsed JSON reply and `user_comments` being the list that was submitted:

```python
for violation in response_obj["violations"]:
    print(user_comments[violation["id"]])
```